**Adding a workspace to a telemetry destination, or removing it (Go)**

Putting a workspace on an organization telemetry destination is a POST to /v1/organizations/telemetry_destinations/{destination_id}/workspaces/{workspace_id}, and taking it off is a DELETE to that same path. The Anthropic Go SDK wraps these requests as the beta methods `Add` and `Remove` of `client.Beta.Organization.TelemetryDestinations.Workspaces`. Watch the second argument: it is the workspace ID for both, not the destination ID that `List` accepts there.

```go
var addParams anthropic.BetaOrganizationTelemetryDestinationWorkspaceAddParams
added, err := client.Beta.Organization.TelemetryDestinations.Workspaces.Add(ctx, workspaceID, addParams)
// added: *anthropic.BetaTelemetryDestinationWorkspace

var removeParams anthropic.BetaOrganizationTelemetryDestinationWorkspaceRemoveParams
removed, err := client.Beta.Organization.TelemetryDestinations.Workspaces.Remove(ctx, workspaceID, removeParams)
// removed: *anthropic.BetaDeletedTelemetryDestinationWorkspace
```

The params values are left empty here to show only their types.